A cheese-subscription shop tested signed agent tokens on a server with rootless Docker, and its notes say nothing about file ownership. Production is a Linux host with ordinary Docker, so the notes are one command short.

In a Docker Compose deployment of self-hosted Claude Managed Agents, the `agent-identity` directory holds the private key that signs agent identity tokens, the short-lived JWTs that name each agent to an MCP server or gateway. Giving the server that key includes handing the directory to root. Run this command in the directory that contains `agent-identity`, which is `compose` if the key's directory was moved there:

```bash
sudo chown -R root:root agent-identity
```

Two setups skip the command: Docker Desktop on macOS and rootless Docker. That explains why the shop's test notes lack it and why its production host needs it.